Three installs call for three fingerprints. If a Claude Enterprise MCP tunnel runs on three installs and you have fingerprinted only one, the other two might still use the certificate authority (CA) you want gone, and their requests would fail as soon as it is revoked. Collect the CA fingerprint for each install, and then take the revocation request to an Owner (an Owner or Primary Owner).